# Five mistaken beliefs about the computer use tool

**"The tool entry has to declare the screen size."** The `computer_toolset_20260801` entry on the Claude API refuses `display_width_px`, `display_height_px` and `display_number` with an `invalid_request_error`. Claude's coordinates always refer to the pixels of the screenshots your application returns. The entry refuses `name` as well, because the toolset version determines what its member tools are called.

**"Zoom is switched with `enable_zoom`."** That field belongs to earlier tool versions and triggers the same error. Zoom is a member tool, so it is controlled in `configs`. This entry withholds it for an environment that lacks it, and also sets a prompt caching breakpoint at the toolset definition:

```json
{
  "type": "computer_toolset_20260801",
  "configs": {
    "zoom": { "enabled": false }
  },
  "cache_control": { "type": "ephemeral" }
}
```

**"`allowed_callers` is open to several values."** For this toolset it accepts `["direct"]` and nothing else. It is one of three optional parameters, along with `configs` and `cache_control`. Only `type` is required.

**"A request gets either the desktop or the browser."** Both can be declared together. The browser use tool suits tasks that remain inside webpages, and it runs independently of the computer toolset with a separate coordinate frame. Where both have a member of the same name, such as `key` or `screenshot`, the `toolset_name` value on the call identifies its owner.

**"More effort is always more accurate, and no thinking always uses the fewest tokens."** Internal benchmarking of the earlier `computer_20251124` tool, which requires a beta header, suggests otherwise for Claude Sonnet 4.6 and Claude Opus 4.6. An `effort` of `max` raises token cost with no accuracy gain on UI tasks, and `medium` is the suggested default for its accuracy-to-cost ratio. `low` produces fewer output tokens than disabling thinking, because Claude retries less when it makes fewer mistakes.